Account information, feedback, signing out and switching workspaces each have a matching tool when Claude is connected to a user's meeting notepad. The tool names are `get_account_info`, `give_feedback`, `sign_out` and `switch_workspace`. These four make up the account-related group in the Granola plugin, and they are shown with the plugin's other tools in the Claude Marketplace listing for Granola, described there as "the AI notepad for meetings."